For a governance decision after an internal investigation, leadership or the board receives four things: a single paragraph on the allegation and scope, the key findings, a high-level view of business impact or exposure without specific legal analysis, and the company's response. The document opens with the role-dependent work-product header set in the plugin configuration. Anthropic's employment-legal plugin, in the claude-for-legal repository, calls this the Leadership/Board summary, and its internal-investigation skill defines it.